Computer Use dramatically widens the range of what Claude can do when compared with text-only interactions. The gain comes from the environment: this collection of Anthropic tools lets Claude interact with a full desktop computer and navigate the visual interfaces found there. Browsing the internet and working with desktop applications become possible, which takes Claude's capabilities much further than exchanging text alone.